Kwame has two trial ports of the same files, one following his team's rules and one written freely, and a raw comparison is swamped with indentation and line-break changes. He needs the real disagreements, each tied to a rule.

The stress-test prompt in Anthropic's Claude Code Migration Kit, `prompts/03-stress-test.md`, gives this job to a third context, the diff inspector, which sees everything. Both outputs first go through `[target formatter]`, so style noise never reaches it. Every remaining difference becomes one row containing:

- the quoted lines from both versions
- the rule section it indicts, or the gap it exposes where the rulebook was silent
- a verdict with evidence

Four verdicts are possible: rulebook right, native right, both defensible, or both wrong. "Native" refers to the version by Translator B, which never saw the rulebook.